**Our router spreads traffic over Opus 4.8, Sonnet 5 and Mythos 5.1. Can all three take `tool_addition` and `tool_removal` blocks?**

Two of them can. Those blocks belong to mid-conversation tool changes, a Claude API beta for adding and removing tools between turns without losing the cached prefix. Claude Opus 4.8 and Claude Mythos 5.1 support it, and Claude Sonnet 5 is explicitly excluded.

The supported Claude models are:

- Opus 4.8, Opus 5, Opus 5.5 and Opus 5.6
- Fable 5, Fable 5.1 and Fable 5.2
- Mythos 5, Mythos 5.1 and Mythos 5.2
- Sonnet 5.5 and Sonnet 5.6
- Haiku 5.5

For a Sonnet route that needs the feature, use Claude Sonnet 5.5 or Claude Sonnet 5.6. Requests also need the beta header `inline-tools-2026-09-15` or `mid-conversation-tool-changes-2026-07-01`; Bedrock Mantle and Vertex have only the latter.